A developer on a weather-data product leaves network settings at their default when installing sandboxes, then finds that the agent's scripts can't resolve any hostname. They want to know the options.

In self-hosted Claude Managed Agents on Kubernetes, `egress.mode` in `cma-values.yaml` sets what sandboxes, the pods that run agent tools, can reach. It takes three values:

- `closed`, the default: your servers and the dispatcher (the component that gives each session its pod), with no DNS server. That explains the failed lookups.
- `publicInternet`: your servers, the dispatcher, a DNS server, and the public internet.
- `gateway`: your servers, the dispatcher, and the hosts that you list, reached through the egress gateway.

If the scripts fetch from just two forecast providers, `gateway` with those two hosts listed fits. The mode line is shown here; turning on the gateway has its own install steps.

```yaml
egress:
  mode: gateway
```